**Q: What's inside the `group` object in Claude Rate Limits API responses? My parser crashed looking for `display_name`.**

Every entry has a `group` object identifying the rate limit group it applies to, and two fields are always present: `type`, one of the `group_type` values, and `id`, an opaque identifier with the `rlg_` prefix.

`display_name` appears only on `model_group` entries. Other group types have none, so a parser that requires it fails on an entry like this batch group:

```json
{ "type": "batch", "id": "rlg_01Wn3pBz6kCg9vHtQ7mLxD5a" }
```

Where it exists, `display_name` is Anthropic's current label for the group, such as `Claude Sonnet 4.x`. It is meant for display only and might change, so show it to people without building logic on it.